**Handoff memo: responsibilities after Enterprise Frontier Safeguards goes live**

To: storage, Claude Console administration and review teams
Subject: Enterprise Frontier Safeguards (EFS, in beta) on our Claude Platform on AWS workspace

**Storage team.** Our bucket lives in a different AWS account from the one used at signup. The **Connect storage** dialog had filled in the signup account under **AWS account ID**, so we changed it. The workspace could use the bucket only after **Test setup** passed.

Treat the arrangement as permanent. Now that a workspace uses the bucket, it is tied to our organization and its storage destination can't be deleted. The bucket saved under **Safety Case and Transcript storage** can't be cleared while the workspace is on EFS. Any move to another bucket starts with a request to the Anthropic account team.

Report a bucket failure to that account team the moment you see it. Anthropic can't write to a broken bucket, and about 1 day after data was sent, Anthropic deletes whatever it hasn't recovered.

**Administrators.** The Compliance API, which records our organization's activity, had to be on before the first request and has to stay on. Its toggle is on the Compliance page in the Claude Console. A request sent while it's off might have no Transcript, and turning it on later might not supply one.

**Review team.** Saving EFS switched off Anthropic Human Review, and EFS never runs with it on. Once that change takes effect, the small, specialized team at Anthropic no longer reviews this workspace's new prompts and responses. The Safety Cases delivered to our bucket are yours to review.